"Can I still change the cover after ordering?" a customer asks a photo book service's Claude chatbot, and gets back a flawless list of cover materials. Nothing in the reply is false, yet it does not help. The developer's single "correct or not" score marks it as a pass.

Two separate metrics solve this for a Claude support chatbot. Response accuracy assesses whether general company and product information is correct, judged against the information Claude was given in context. The target for that introductory information is 100 percent.

Response relevance assesses how well a reply addresses the customer's specific question or issue. Evaluate a set of conversations and rate each response, using LLM-based grading, where a language model does the rating, to handle scale. The target is 90 percent or above. The cover materials reply passes accuracy and fails relevance.